The URLs that web fetch may retrieve in a Claude Messages API request are gathered from sources such as user messages and tool results. With no configuration, all of those sources count. To choose which ones feed the set of fetchable URLs, a request adds the optional `url_sources` object to its `web_fetch_20250910` tool entry, as in this example that accepts URLs from user input and none from client tools:

```json
"tools": [
  {
    "type": "web_fetch_20250910",
    "name": "web_fetch",
    "url_sources": {
      "user_input": {"type": "all"},
      "client_tool_results": {"type": "none"}
    }
  }
]
```